An editor at a trade magazine, Henrik, has a house style guide, a formatting script, and a layout template. He would like Claude to use them when it prepares an article but leave them aside when someone asks an unrelated question.

On the Claude Platform, the thing that packages this material is a skill. A skill is a folder of instructions, scripts, and templates that Claude loads only when a task calls for it. Henrik's style guide would go in as instructions, his script as a script, and his layout as a template, all in one folder. Anthropic presents skills as the way to give an agent a team's expertise. His developer can upload and version the folder through the Skills API, which is generally available on the Claude Platform, and attach it to any request.